Ultrareview is one of the ways to get a code review from Claude. You start it from Claude Code, and it runs in a cloud sandbox. Using it requires signing in with a claude.ai account, and its own availability details should be checked before you plan around it. By comparison, the `/code-review` command runs in your Claude Code session.